Reliability and efficiency favor having Claude execute most of the utility scripts that an Agent Skill bundles. Complex logic is the case for reading a script instead. An author signals the usual intent with wording like "Run `analyze_form.py` to extract fields" and the other intent with "See `analyze_form.py` for the field extraction algorithm." The same file can be used either way, which is why Skill instructions should state the distinction: run the script, or read it as reference.